**Q: I keep seeing "context editing" and "compaction" for the Claude API. Aren't those two names for the same thing?**

No, they address different problems, even though both are server-side edits configured in the `context_management.edits` array and both are used through the beta endpoint. Context editing removes content that has gone stale. A large tool result that your agent has already mined is the typical target, and tool use clearing swaps it for a short placeholder. Compaction is for content that still matters but is too bulky to keep word for word: once the conversation gets too long, the API summarizes older turns and shrinks the whole history.

To choose, ask whether the agent still needs the older material. If it is finished with it, drop it with context editing. If it needs the gist, compress it with compaction.